**I left one of our org-provided servers off `allowedMcpServers` so it would be blocked, but Claude Code still loads it. Is the allowlist broken?**

The allowlist is working; it just doesn't cover these servers. Anything provided through `managedMcpServers`, the managed setting (v2.1.259 or later) that gives every user remote MCP servers, skips the `allowedMcpServers` check. Omitting a provided server from that list therefore does nothing.

`strictPluginOnlyCustomization` won't stop it either. With `mcp` in that setting's list, users can't add servers through `~/.claude.json` or `.mcp.json`, but provided servers keep loading.

The denylist is the control you want. Add a `deniedMcpServers` entry that matches the server, in either managed settings or user settings, and Claude Code blocks it.